**Tracing on/off changes to redaction, public projects, web search and geolocation**

When an organization switches content redaction, public projects, web search or geolocation on or off, the Compliance API activity feed (`GET /v1/compliance/activities`) records the new state in `current_value` and the earlier state in `previous_value`. Each of those fields is a boolean, may be null, and may be omitted. The change is an entry in the `updates` of a `claude_organization_settings_updated` activity, and its `type` is, in the same order as the settings above, `redact_content`, `public_projects_enabled`, `web_search_enabled` or `geolocation_enabled`.